To find out which member a spend limit applies to, read the tagged ID held in `user_id`. This read-only String is the only attribute inside the `user` variant, and that variant exists in two places, giving the schema paths `items.scope.user.user_id` and `items.source.user.user_id`. Both paths are part of `anthropic_effective_spend_limits`, a data source offered by the Anthropic Terraform provider, which is beta pre-release software.